Workload authorization grants (WAG) are a beta part of agent identity in Claude Managed Agents on the Claude API, available by request. With WAG, an agent calls an OAuth-protected MCP server under its own identity rather than as the developer who built it. The developer has no token or secret to create, store, or rotate. The design is based on the Workload Authorization Grant draft specification, published as `draft-carleton-workload-authz-grant` at https://datatracker.ietf.org/doc/draft-carleton-workload-authz-grant/.